**Users can't connect to an Anthropic-hosted entry in `mcp_servers`**

An organization deploys Claude for Excel, PowerPoint, Word, or Outlook through a third-party platform such as Amazon Bedrock or an LLM gateway, and users cannot connect to one server from the add-in's `mcp_servers` list. If that entry points at `microsoft365.mcp.claude.com`, adjusting configuration won't help, because nothing the organization can set makes it work. The fix is to take the entry out. That address belongs to Anthropic's hosted Microsoft 365 connector, which the add-ins don't support on third-party platforms.